For debugging, Kwame added `echo "checking..."` to the top of a script that vets Claude Code's tool calls. Since then, the JSON verdict printed below that line is ignored.

The script is a Claude Code hook, a command run automatically on a lifecycle event. For a hook that isn't async, stdout counts as JSON output only when it is one JSON object, on a single line or spread over several, with nothing around it but whitespace. Kwame's extra line means the output is no longer wrapped in `{` and `}`, so Claude Code reads it as plain text. A JSON array or a quoted JSON string is plain text by the same rule.

A single block that starts with `{` and ends with `}` but isn't valid JSON is treated differently: it is a parse failure. Kwame removes the line or sends it to stderr:

```bash
echo "checking..." >&2
```